**What does the reveal_token response look like?**

*Writing a parser. Response shape for revealing a tunnel token?*

A 200 response from `POST /v1/tunnels/{tunnel_id}/reveal_token` in the Claude API's Tunnels API is a `BetaTunnelToken` object with three fields. `type` is always `"tunnel_token"`. `id` is a string that identifies the current token value and changes on rotation. `tunnel_token` is a string containing the connector token used to run the tunnel, which you should treat as a credential. With placeholder values, the body looks like this:

```json
{
  "id": "id",
  "tunnel_token": "tunnel_token",
  "type": "tunnel_token"
}
```

The Tunnels API is in research preview, requires the `anthropic-beta: mcp-tunnels-2026-06-22` header, and may change without a deprecation period.